**Do updates to an existing review file trigger a message too?**

Yes. With bucket notifications configured for Enterprise Frontier Safeguards (EFS, beta) on Google Cloud, an update produces a Pub/Sub message just as a newly written file does, provided the file is under a watched prefix (`review-cases/` or `review-notices/`). A message becomes an alert through one further piece that the platform adds itself: a subscription serving its on-call or ticketing tool. That subscription attaches to the topic named in the notification commands, `efs-cases`, and it helps the company serving Claude notice each Safety Case and Safety Notice.